Authentication on the Claude API works through a credential that travels with each request and tells the API who is calling. The caller can be a person, such as you, or a service account in your organization. Accounts and organizations in the Claude Console (`platform.claude.com`) have four methods for code that calls Claude: CLI sign-in, Workload Identity Federation, App Attest and a Developer API key. The place where the code runs decides which of the four to use.